**MCP server (Claude Code)**

An MCP server is a program that gives Claude tools, prompts, or resources over MCP, the Model Context Protocol, an open standard for connecting AI tools to external data and services. Claude Code supports four ways of adding one:

- with the `claude mcp add` CLI subcommand
- in `.mcp.json`
- through a plugin
- as a claude.ai connector, which is a server added to your claude.ai account